A developer at a scooter insurance startup has a blank page where the chatbot's expected behavior should be. She wants a sample conversation to pattern hers on, from hello to goodbye.

Anthropic's customer support agent guide for Claude Platform offers one, set in car insurance. Claude opens by warmly greeting the customer. Asked about insuring a new electric car, Claude gives relevant information on electric vehicle coverage, and it answers questions about unique electric vehicle needs accurately, with links to sources. When the customer raises something unrelated to insurance or cars, Claude clarifies that it does not discuss unrelated topics and steers back to car insurance. After the quote is presented, Claude answers follow-up questions as needed, guides the customer to the next steps in the insurance process, and closes the conversation. The developer can rewrite each turn for scooters.